The span column in the review table of clinical-note-extract holds the verbatim text from the clinical note behind each extracted value. According to the skill, which is part of the healthcare plugin in Anthropic's anthropics/healthcare repository, this column lets a clinical reviewer accept or reject each row without re-reading the note. In the skill's sample table, the variable `fev1_percent_predicted` has the value 47 % and the span "FEV1 47% of predicted".